An events company's assistant operates ticketing software on a desktop. Its tool definition for Claude's computer use tool, written for version `computer_20251124`, has a `defer_loading` option at the top level. While converting the definition to the `computer_toolset_20260801` toolset, the developer copies that line across in the same position.

That position is not supported on a toolset entry. The toolset is one `tools` entry that bundles 17 member tools, among them `screenshot`, `type` and `zoom`, and it has a `configs` object keyed by member, as in `"configs": {"zoom": {"enabled": false}}`. Any `defer_loading` moves from the entry into `configs`. One condition applies: the value must be the same on every enabled member, so `screenshot` can't differ from `left_click`. The developer should also remove any other options that client toolset entries don't support, in the same change as the rest of the migration.